**Q: How many steps are in the Claude for Government org setup wizard, and what are they?**

There are five, in this order:

1. **Welcome** covers single sign-on and provisioning, which your tenant administrator configures outside the wizard.
2. **Seat tiers** lists every tier available to your organization.
3. **Seats & credits** displays the status of checks from the Readiness page.
4. **Products** holds the switches for the Claude products your members sign in to, and it is marked **Optional** in the step list.
5. **Finish** shows your organization's full readiness checklist.

An organization owner can leave from any of these steps with **Continue later** and return through the setup banner in the organization admin portal.